# Troubleshooting: Claude asks for a GitHub owner, and you already are one

**Applies to:** Claude organizations with zero data retention (ZDR) enabled for Claude Code.

**Symptom.** You open Organization settings > Git providers (claude.ai/admin-settings/source-control) and try to link the Claude GitHub App to your Claude organization. An error may appear saying that you need to be an owner of the GitHub organization. You check GitHub and find that you already hold the owner role.

**Cause.** The wording of the error points at GitHub permissions, but permissions are not the obstacle. To link the app, Anthropic has to store your organization's GitHub connection. ZDR doesn't allow Anthropic to store that connection, so an organization with ZDR enabled for Claude Code can't link the Claude GitHub App.

**Steps that won't help.**

- Changing anyone's role in the GitHub organization.
- Adjusting the app's permissions on GitHub.
- Disconnecting GitHub from Claude and connecting it again.

None of these actions affects ZDR, so linking fails in the same way afterward.

**How to confirm.** Find out whether your Claude organization has ZDR enabled for Claude Code. If it does, ZDR explains the failed link, even when the message talks about ownership.

**Resolution.** If your organization needs GitHub linking, contact your Anthropic account team to discuss your ZDR configuration.